After a ticketing company added its own encryption key, developers noticed that pull requests stopped getting automated feedback and that browser coding sessions wouldn't start. An owner enabled the web product, and nothing changed.

Both symptoms are expected in a Claude Enterprise organization with a customer-managed encryption key (CMEK). Claude Code on the web is off, and members can't begin new sessions even when an owner enables it. Code Review is off too, so it doesn't run on pull requests.

The team still has ways to work. Claude Code Desktop starts out off, but an owner can enable it for local sessions in claude.ai, under **Organization settings**, on the Claude Code page (https://claude.ai/admin-settings/claude-code). Claude Code on the CLI is also encrypted with the organization's key, including message content, so developers can move their work to the terminal.